**Bringing back "tone" after it was cut**

The owner of a Claude-powered email drafter reads the suggested grading criteria and finds a line saying that tone was considered and dropped, followed by a short reason. The owner disagrees and asks for it to return. That correction was easy because the discarded option and its reasoning were written down next to the chosen ones. An eval's rubric proposal is expected to carry both the included and the rejected criteria for this purpose.